An engineer who enjoys cryptography runs a home-renovation estimator on the Claude Messages API. She asks how she could tell if an entry about an Anthropic employee viewing her content were later altered, given that the entries reach her from Anthropic's own servers.

Claude Platform answers this with the transparency log, which is in beta and belongs to Access Transparency, the feature for eligible customers that records human views of covered content. The log is an append-only, signed record, and an organization can verify it independently of Anthropic's serving systems. This makes Access Transparency events tamper-evident.

Timing sets the boundary. An event is committed to the log only if it is recorded after the organization's transparency log is created. Her verification can therefore cover events from that point forward, while earlier events have no commitment in the log to check.